Controlling which outbound hosts receive an environment variable secret is a setting of the vault credential in the Anthropic Terraform provider. Two nested options exist for it, one named `limited` and one named `unrestricted`, and a configuration uses either of them. On the `anthropic_beta_vault_credential` resource they sit in `auth.environment_variable.networking`, the attribute that determines the hosts on which the secret value is substituted.

```terraform
environment_variable = {
  networking = {
    limited = {
      allowed_hosts = ["*.example.com"]
    }
  }
}
```